A hotel-rate monitor should let Claude navigate only to a handful of booking sites, and a crashed run should not leave the browser open. Its developer writes the agent loop personally and was about to add an address check inside it.

With the beta browser toolset in Anthropic's Python and TypeScript SDKs, that check is a URL policy for `navigate`, and the SDK runs it. Anthropic's manual-loop example gives the policy to the constructor of the driver, `MyBrowser`, a subclass of `BetaAbstractBrowserToolset20260801` built around `backend`, the developer's browser automation wrapper. Python closes the driver through a `with` block:

```python
with MyBrowser(backend, url_policy=url_policy) as browser:
    ...  # the loop
```

TypeScript closes it in `finally`:

```typescript
const browser = new MyBrowser(backend, { urlPolicy });
try {
  // the loop
} finally {
  await browser.close();
}
```

The whole loop belongs inside the block, since a call after `close` raises `ToolsetUsageError`.